**The Claude Console warns that my environment blocks MCP servers when I add a tunneled one to a session. Should I just tick Allow MCP servers?**

The recommended practice is to leave that checkbox unchecked and allow the specific host. In the Claude Managed Agents **Create session** dialog box, click **Edit environment**, which opens the environment in a new browser tab. Under **Networking**, add the host from the server card's **Resolves to** line, such as `wiki.abcd1234.tunnel.anthropic.com`, to **Allowed hosts**. Click **Save** and go back to the tab with the dialog box.

If no warning shows below the **Environment** field after you select an environment, skip this edit. MCP tunnels, which reach servers in your private network, are in research preview on Claude Platform.